A dog groomer who already pays for Claude wants a booking website and perhaps a phone app for her regulars. She has no developer and no hosting account, and she wonders whether anything that connects to Claude can both make the site and keep it online.

Floot, a plugin listed in the Claude marketplace, is meant for this. Its listing describes it in one line: "Build and host websites and mobile apps using your own Claude subscription." That line covers both halves of her problem, since the plugin is for building the thing and also for hosting it. It covers websites as well as mobile apps, and the building runs on the subscription she already holds. To start, she opens the Floot page in the Claude marketplace and uses the "Add to Claude" button there.